Every shell at a film subtitling company starts with `ANTHROPIC_BASE_URL` pointing at a shared caching proxy. An engineer has just logged in to a dedicated `ant` profile named `admin` with the `org:admin` scope, and he is ready to put the token in his environment for Admin API calls.

Order matters here. If the variable is still set, the proxy or gateway named in it gets the admin token. He clears it first:

```bash
unset ANTHROPIC_BASE_URL
export ANTHROPIC_AUTH_TOKEN=$(ant auth print-credentials --profile admin --access-token)
```

The change has a side effect that outlasts the admin work: calls from that shell skip the proxy until the variable is back. When he finishes, he runs `unset ANTHROPIC_AUTH_TOKEN`, reactivates his earlier profile with `ant profile activate`, and then either sets `ANTHROPIC_BASE_URL` to its previous value or closes the shell.